Gabriela runs an online plant shop and has hired a contractor to build a Model Context Protocol (MCP) server with a shopping cart. The contractor warns her that if the protocol remembers nothing between calls, a cart that fills up over several steps may be impossible.

A cart is still possible. MCP proposal SEP-2575, "Make MCP Stateless" (created 2025-06-18, status Final), explains that protocol-level statelessness does not prevent stateful applications. HTTP is a stateless protocol, and most of the web is built on it. The restriction is that state cannot exist in the protocol itself. It should be specified in the request or, failing that, as a reference to state that the server or client tracks.

The contractor can send the cart's contents with each request, or send a cart identifier that the server looks up. The SEP is historical, so the current MCP specification governs the implementation.